An old test build is flooding a game studio's Sentry project with reports, and the backend programmer wants to throttle or switch off the credential that build uses. In Sentry that credential is a client key, also called a DSN. The Sentry API reference in the sentry-api skill of Anthropic's claude-tag-plugins repository lists keys at `/api/0/projects/{org}/{project}/keys/`, where each one shows `dsn.public`, `dsn.secret` and `rateLimit`. After finding the right key in that list, he updates it by its ID:

```
PUT /api/0/projects/{org}/{project}/keys/{key_id}/
{"isActive":bool,"rateLimit":{"count","window"}}
```

The body has a boolean `isActive` field for the key's active state and a `rateLimit` object with a `count` and a `window`. The same single-key path also supports GET and DELETE.